`ListResourcesResultResponse` is the successful response that an MCP server sends for a `resources/list` request, the request a client uses to ask which resources the server has. In the Model Context Protocol 2026-07-28 schema it holds `jsonrpc` set to `"2.0"`, an `id` of type `RequestId`, and a `result` of type `ListResourcesResult`.

```typescript
interface ListResourcesResultResponse {
  jsonrpc: "2.0";
  id: RequestId;
  result: ListResourcesResult;
}
```